A file that arrives embedded in an MCP tool's answer, for example from Google Drive or Microsoft 365, gets saved by Claude Desktop on 3P (third-party) no matter how the download setting is configured. For the downloads that the setting does govern, recent versions prompt ahead of each managed server's first file and leave subsequent files to tool policy and permission mode. That setting is the managed-configuration key `mcpFileDownloadsEnabled`.